A score of 93.5% cost $5.39 USD per attempt, and a score of 88.9% cost $1.05 USD, for the same model on Anthropic's internal agentic-coding benchmark. The higher result came at `high` effort, the model's default on the Messages API, and the lower one at `low`. Both were measured with a single attempt per task and no advisor, using Claude Fable 5.2.